The beekeeping advisor has two code paths: one function sends the opening question, and another handles follow-ups. The developer added request comparison only to the follow-up function, and the second turn never finds anything to compare with.

This follows from how cache diagnostics on the Messages API opts in. The API stores a fingerprint (hashes and token-count estimates) only for a request that carries the `diagnostics` object. The opening call omitted it, so nothing was stored and the lookup returns `previous_message_not_found`. A stored fingerprint is keyed by the response `id`, scoped to the organization and workspace, and expires after a short period.

The opening call in the Python SDK needs the object too:

```python
response = client.beta.messages.create(
    model="claude-opus-5-6",
    max_tokens=1024,
    cache_control={"type": "ephemeral"},
    system=SYSTEM,
    messages=messages,
    diagnostics={"previous_message_id": None},
)
prev_id = response.id
```

The follow-up then passes `prev_id` as `previous_message_id`, soon afterward and from the same workspace.